**`publish_policy` on `org_library_submission_created`**

On an `org_library_submission_created` activity, which the Compliance API endpoint `GET /v1/compliance/activities` returns when a member submits a skill or plugin to the organization library, `publish_policy` holds the organization's Publishing setting at the time the submission was made. The value "review" corresponds to the setting Requires review, and "open" corresponds to Open. The enum has two further values, "off" and "unspecified", for four in total.